Quality is seldom the risk when you strip irrelevant tokens from Claude API requests; the open question is whether the change lowers total cost. In Anthropic's measurements, not every trimming lever did. One lever can affect another, and any of them can interact with prompt caching, so the figure to watch is the net effect. After each change, verify that the cached prefix of your prompt is still intact. The tool for that check is cache diagnostics.